Marco has traced a problem to one environment variable, and he is tempted to delete it from every machine in his fleet before lunch. He operates a Claude Code self-hosted environment (public beta, Team and Enterprise plans), where runners on his network execute cloud sessions. His test runner's log showed an `auto mode server check` line ending in `off`, so some model requests missed auto mode's server-side classifier review.

When the fix for an `off` result is removing a variable, the test runner comes first:

1. Remove the variable on the test runner.
2. Restart that runner.
3. Test again in a new session in auto mode, for example by asking Claude to run `touch /tmp/auto-mode-check`.

If every matching line for the new session ends in `on`, the session reports that the review reached it. The check needs Claude Code v2.1.341 or later on the runner and in the session.